# Side by side: builders in Java, struct literals in Go

A structured outputs request sends Claude a JSON schema that its response must follow. The Claude Java and Go SDKs assemble that request in different styles. In both snippets, `schema` is an already prepared raw schema: a `JsonOutputFormat.Schema` in Java and a `map[string]any` in Go.

Java works from the inside out through three builders.

```java
AnthropicClient client = AnthropicOkHttpClient.fromEnv();

OutputConfig outputConfig = OutputConfig.builder()
    .format(JsonOutputFormat.builder().schema(schema).build())
    .build();

MessageCreateParams createParams = MessageCreateParams.builder()
    .model(Model.CLAUDE_OPUS_5_6)
    .maxTokens(1024)
    .outputConfig(outputConfig)
    .addUserMessage("List the ingredients in this recipe: ...")
    .build();

client.messages().create(createParams);
```

Go writes the whole request as one nested literal.

```go
client := anthropic.NewClient()

message, _ := client.Messages.New(context.TODO(), anthropic.MessageNewParams{
	Model:     anthropic.ModelClaudeOpus5_6,
	MaxTokens: 1024,
	Messages: []anthropic.MessageParam{
		anthropic.NewUserMessage(anthropic.NewTextBlock("List the ingredients in this recipe: ...")),
	},
	OutputConfig: anthropic.OutputConfigParam{
		Format: anthropic.JSONOutputFormatParam{Schema: schema},
	},
})
```

| Step | Java | Go |
|---|---|---|
| Create the client | `AnthropicOkHttpClient.fromEnv()` | `anthropic.NewClient()` |
| Hold the parameters | `MessageCreateParams` | `anthropic.MessageNewParams` |
| Name Claude Opus 5.6 | `Model.CLAUDE_OPUS_5_6` | `anthropic.ModelClaudeOpus5_6` |
| Add the user turn | `.addUserMessage(...)` | `anthropic.NewUserMessage(anthropic.NewTextBlock(...))` |
| Send | `client.messages().create(createParams)` | `client.Messages.New(...)` with a context first |

The layers match one for one. The schema belongs to the format, the format belongs to the output config, and the output config belongs to the message parameters.

An ingredient list calls for an array, which a flat schema of strings and booleans doesn't show. Java developers can study `StructuredOutputsRawExample.java`, whose schema is nested and includes arrays and descriptions. Look in the `anthropics/anthropic-sdk-java` repository, in the directory `anthropic-java-example/src/main/java/com/anthropic/example/`.